Bringing a disabled Claude Managed Agents (beta) webhook endpoint back takes two steps: fix the cause, then re-enable it in the Claude Console (unnecessary if a new endpoint has replaced it). Don't expect the missed notifications afterward, as nothing emitted while it was off gets replayed. This recovery path applies whether the endpoint returned a redirect, resolved to a non-public IP address, or failed continuously for a sustained period, the three causes of auto-disable.